Each row in the request log of a wedding-speech drafting app has a "quick or normal" column, which the developer fills by copying whatever the app asked for. That records intent, not the result.

Claude's Messages API reports the result directly. When a request opts in to fast mode (up to 2.5x higher output tokens per second, at premium pricing) with `speed="fast"`, the response's `usage` object carries a `speed` field naming the speed at which the request ran. With the Python SDK and Claude Opus 5.5:

```python
client = anthropic.Anthropic()

response = client.messages.create(
    model="claude-opus-5-5",
    max_tokens=1024,
    speed="fast",
    messages=[{"role": "user", "content": "Hello"}],
)

print(response.usage.speed)  # "fast" or "standard"
```

The value is either `"fast"` or `"standard"`, and in the raw JSON it sits beside `input_tokens` and `output_tokens`. Storing `response.usage.speed` makes the column accurate.